# Decision guide: what confines a Code session on each operating system

An agency rolling out Claude Desktop on Claude for Government can use this guide to decide what to rely on for Code sessions, the app's software development mode. **Allowed network hosts** and **Allowed workspace folders** are organization settings on the Config page, from which the app builds a sandbox for shell commands on macOS and Linux.

**For Windows workstations,** plan around your own controls. Windows has no operating-system-level sandbox for Code sessions. Shell commands run directly on the device, subject to the permission mode the user picks for the session and to the agency's endpoint and network controls. Neither of the two settings confines what those commands reach, read, or change.

**For Linux workstations,** install both `bubblewrap` and `socat` on every machine, because the sandbox needs both packages. When one is missing, or when the sandbox cannot start, shell commands can run unsandboxed, the way they do on Windows.

**For any operating system,** configuring **Allowed workspace folders** still has two effects. The app starts a Code session only in a permitted folder, and Claude's file reading and editing tools refuse files outside the permitted folders. The exceptions are files that Claude Code keeps for the session and reads of plugin files. On Windows, this folder rule therefore binds the file tools but not the shell commands.

**For developers who ask to work somewhere other than the local machine,** the default is the local workstation. SSH remote sessions stay off unless the agency allows specific hosts in Claude Code's managed settings on the device. Code sessions inside a Windows Subsystem for Linux (WSL) distribution are off by default on Windows devices set up through device management.